**If I go with one of the cheaper current Claude models instead of Opus, do I give up context size? What else is in the lineup?**

You keep the same limits. Alongside Claude Opus 5.6, the current lineup has three models, each with a 1M-token context window and a 128K-token max output on the synchronous Messages API. Prices are input / output per million tokens:

- **Claude Fable 5.2:** $8 / $40, adaptive thinking always on, June 2026 knowledge cutoff.
- **Claude Sonnet 5.6:** $2 / $10, adaptive thinking always on, October 2026 knowledge cutoff.
- **Claude Haiku 5.5:** from $0.10 / $0.50, adaptive thinking, June 2026 knowledge cutoff.

Adaptive thinking means the model decides how much to think, steered by effort. Claude Sonnet 5.6 and Claude Haiku 5.5 are priced below Claude Opus 5.6 ($4 / $20), while Claude Fable 5.2 is priced above it.